**What `ant beta:sessions connect` puts on screen**

Once attached in a terminal, `ant beta:sessions connect` (in `ant` CLI 1.32.0 or later) streams the conversation of a Claude Managed Agents session as it develops. Messages appear along with tool calls, and every call carries its duration and its outcome. A status bar reports one of three states: running, idle, or waiting for your approval. A session that is `terminated` or has been deleted is shown read-only.